A consultant is mapping a client's agent for a handover document. The agent, a Managed Agents agent on Amazon Bedrock, draws tools from several MCP servers, and he needs to show which tool settings go with which server.

He can read this with the `anthropic_beta_bedrock_agent` data source in the Anthropic Terraform provider, which is in public beta. Within the `tools` list, the nested schema `tools.mcp_toolset` has three read-only attributes:

- `mcp_server_name` (String)
- `configs` (Attributes List)
- `default_config` (Attributes)

The `mcp_server_name` value tells him which server a toolset relates to. The `default_config` attribute is the resolved default configuration for all tools from that MCP server. Each entry in `configs` carries a `name`, an `enabled` flag and a `permission_policy`. The servers the agent connects to are listed separately, in the top-level `mcp_servers` attribute.